**For React Native video sessions in the Zoom plugin, the OAuth skill comes first, right?**

No, the order is the reverse. The React Native Video Sessions use case, part of the partner-built Zoom plugin for Claude in Anthropic's `knowledge-work-plugins` repository, lists the skills to use in a sequence that it calls a skill chain. That chain has two entries: `video-sdk/react-native` is first and `zoom-oauth` is second. So for a custom iOS/Android video session app built with `@zoom/react-native-videosdk`, the plugin starts from the React Native Video SDK skill and then moves to the OAuth skill.